**Q: I dropped the `skills` key from our bootstrap response to pull all admin-provisioned skills out of the Claude for Microsoft 365 add-in. Users still have them. Why?**

Leaving the key out doesn't remove anything. When a bootstrap endpoint's response has no `skills` key, the add-in keeps the skills that it already has. To remove every skill that your endpoint provisioned, keep the key and return an empty array as its value:

```json
{
  "skills": []
}
```

The snippet shows only the `skills` key. An empty array tells the add-in to remove them all, while an absent key leaves things as they are.